The "Recommended next steps" part of the ip-legal infringement-triage memo, from Anthropic's claude-for-legal repository, lists four kinds of action. The first is a formal opinion from counsel or routing to the IP OC (outside counsel) named in the practice profile. The second is evidence preservation and a hold, if a litigation clock is running. The third is fact development, such as access logs, prosecution history, market studies or survey evidence. The last is routing under the profile's `## Enforcement posture` section, if the posture is to assert.